Comparative claims, those that name a competitor or imply one, receive heightened scrutiny in the marketing-claims-review skill from Anthropic's claude-for-legal product-legal plugin. The skill lists three fix patterns. "Faster than Slack" needs either head-to-head data the company can defend or abstraction to "faster than legacy chat tools" with substantiation. "The only platform that does X" is false if anyone else does X, so the copy should say "The first platform to..." (if true) or drop "only". In place of "[Competitor] can't do this", the company shows its own feature and lets the viewer compare.